**`~/.claude.json` in Claude Code**

`~/.claude.json` is the file in which Claude Code keeps your account details, your MCP servers, and per-project state. The MCP servers it holds include those with `user` and `local` scope. It should not be confused with your `settings.json` files or with `.mcp.json`, which are separate files. If no file exists at `~/.claude.json`, Claude Code starts with default settings and none of what the file held.